**Q: Admin question. Can I stop certain connector apps from rendering inside our staff's Claude chats?**

Yes, if you're an owner on a Team or Enterprise plan. The feature you're describing is interactive connectors, which open live interfaces such as dashboards, task boards or design tools directly in a Claude conversation, either as inline cards or in fullscreen view. Team and Enterprise plan owners can go to Organization settings > Connectors and disable the specific tool calls that render those interactive connectors. The control works at the level of individual tool calls, so you choose which ones to turn off.